**How much is used, and when does it reset? Claude Code status line fields**

A status line script for Claude Code can answer two questions about a claude.ai Pro, Max, or Ultra subscriber's rate limits. How much of a window has been consumed arrives as a number on a 0 to 100 scale, named `used_percentage`. When the window resets arrives as Unix epoch seconds, named `resets_at`. The rolling `five_hour` window and the weekly `seven_day` window each carry this pair within the `rate_limits` object on stdin, which is absent before the first API response.